In the `budget_reached` state, an `idle` Claude Managed Agents (beta) session answers every `user.message` with a 400, and this lasts until the budget is raised or removed. Because stopping and continuing dynamic workflow runs are both requested through a `user.message`, neither request works before the budget is changed. When raising it, note that the budget's amount is in cents, so "500" is $5.